**`telemetry.log` event for Claude Code mods**

`telemetry.log` fires when a telemetry record is about to be logged. A mod, which is a Claude Code plugin with a hooks module, must register its hook for this event with the filter `{ to: 'collector' }`. If the filter is missing, the mod fails `claude plugin validate`. In the call below, `on` is the first argument passed to the mod's `register` function.

```js
on('telemetry.log', { to: 'collector' }, hook)
```